**Q: I heard that Claude Code's auto-mode has another Claude check bash commands. True? And does it make dedicated tools unnecessary?**

The first part is true. Auto-mode, which was in research mode when Anthropic published its agent harness design article on April 2, 2026, provides a security boundary around the bash tool by having a second Claude read the command string and judge whether it is safe. The article said this pattern can limit the need for dedicated tools, which are action-specific tools with typed arguments, but that it should only be used for tasks where users trust the general direction. Dedicated tools can still earn their place for certain high-stakes actions, and the decision to promote actions to tools should be continually re-evaluated.